**Q: One of my MCP tools kicks off work that can run for ten minutes. Is there a standard way to handle that without making the client sit and wait?**

Yes, use MCP Tasks, a Model Context Protocol extension for running long MCP operations asynchronously. When a request will take a while, the server doesn't block until the work is done. It returns a durable task handle right away. With that handle, the client can poll to check progress, supply input if the operation needs some along the way, and fetch the final result later, even after losing its connection and reconnecting. Tasks were designed for tool calls that take seconds, minutes or longer, such as CI pipelines, batch processing and human approvals.